Waiting and failing are the two things that can happen when a dynamic workflow run, an agent-started job spread over many threads in Claude Managed Agents (beta), needs a lot of threads. It waits when 64 are already working: the next thread is created only after one finishes. The API makes no promise about that 64, which is the current number. It fails when its total over its life exceeds the server's limit, stated as 1,000, although the count might still go past that. The failure carries `result.error.type: "thread_limit_error"`.